**Writing back what a channel holds versus copying it elsewhere**

Repeating a Slack channel's current participation mode in an update passes the availability check, whether or not that channel offers the mode. Copying the value to a second channel is a different case: if the mode is unavailable there and isn't already stored, the Claude Tag API returns `400`. A successful resend therefore says nothing about whether other channels can take the mode. The values subject to this rule are `{"type": "always_awake"}` and `{"type": "thread"}` in `reply_mode`. The API is a beta restricted to Claude Enterprise organizations.